**Decision guide: what to buy when a Claude API eval is too noisy**

Use this guide when an eval of an application built on the Claude API has a baseline run and you must decide whether it can support a decision.

**Start with three numbers.**

1. *Noise floor.* Take the baseline run at the rep count it really used. With n cases and R reps (repeat runs of each case), the noise floor is the half-width of the 95% confidence interval on the paired difference in the target metric at that n × R.
2. *Headroom.* Subtract the baseline score from the ceiling.
3. *Shipping threshold.* This is the smallest improvement that would actually be shipped on.

**Compare them.** If the noise floor is larger than the headroom, the eval lacks the resolution for the decision. The same is true if it is larger than the shipping threshold. Exceeding just one of the two is enough. State the problem plainly, with the numbers, and then pick a lever.

**Levers, listed in order of cost:**

| Order | Lever | Note |
|---|---|---|
| 1 | More reps | This is the cheapest lever, and a paired design stretches each rep further. |
| 2 | More cases | This raises n instead of R. |
| 3 | A different metric | Replace a binary metric with a pairwise or continuous one. |
| 4 | A trimmed set | Iterate on the discriminating cases only, then confirm on the full set at the end. |

The fourth lever includes its final step: the full-set confirmation run is part of it.

**If the case set is not yet sized,** treat the first two levers as one choice. Case count and rep count both turn the same noise dial, so set their budget together at sizing time instead of fixing the cases first and reaching for reps later.